`mcp_servers` and `tools` are the two arrays that configure the beta MCP connector in a Messages API request. A Model Context Protocol (MCP) server definition goes in `mcp_servers` and holds connection details such as the URL and authentication. An MCP toolset goes in `tools` and decides which of that server's tools are enabled and how they are configured:

```json
{"type": "mcp_toolset", "mcp_server_name": "example-mcp"}
```